To hide its own polling from the timeline it builds, an exporter at a pet-supply marketplace filters out admin-key events, since it authenticates with an Admin API key. Its requests keep appearing anyway.

The filter targets the wrong actor type. The Compliance API Activity Feed logs a call to the Compliance API as `api_actor`, and this holds for both Compliance Access Keys and Admin API keys. Dropping all `api_actor` records would remove too much, because that type also covers Claude API requests made with a customer-issued API key. Each one carries `api_key_id`, `ip_address`, and `user_agent`, so match on the key, as in this Python check:

```python
actor = activity["actor"]
mine = actor["type"] == "api_actor" and actor["api_key_id"] == EXPORTER_KEY_ID
```

`EXPORTER_KEY_ID` is the exporter's own stored value.